**Why the reviewer's critique appears all at once**

In the road trip planner quickstart (anthropics/claude-quickstarts), the planner's reply renders token by token, yet the critique from the reviewer agent shows up in one piece. The reviewer works in a subagent thread, and subagent threads, like tool calls, reach the client only as buffered events. The limit belongs to Claude Managed Agents streaming previews, which exist just for the primary thread and just for `agent.message` text deltas and the start of `agent.thinking`.